**P&L sheet of the close packet**

The P&L sheet is Sheet 1 of the close packet workbook from the month-end-prep skill in Anthropic's small-business plugin. It is a formatted copy of the ledger's profit and loss statement for the target month, in two columns: Category and Amount. A month-over-month comparison column is included if prior-month data is available. The required rows, in order, are:

1. Revenue subtotal
2. COGS subtotal
3. Gross Profit (bold)
4. Gross Margin % (bold, formatted as %)
5. Operating expenses by category, each on its own row
6. Total Operating Expenses
7. Net Income (bold)